Tutoring software for universities often runs all Claude traffic through one account. Suppose one university asks to own the storage and the key itself, and the developer needs a task list.

Claude Platform handles this as a customer-held bucket and key with Enterprise Frontier Safeguards (EFS). Three things need configuring:

- **Bucket:** the customer's own storage, called External Storage in the Admin API.
- **Key:** the customer's own key, if it uses one.
- **Linked workspace:** a workspace tied to that one customer's user profile.

When the university already has a linked workspace, one Admin API request attaches the bucket, turns off Anthropic Human Review, and sets `transcripts_storage` and `safeguards_storage` to the same bucket. If a key is used, no request, even a test, should go through the workspace before it is attached. A workspace on Legacy zero data retention (Legacy ZDR) can't turn on EFS, so a new linked workspace is needed.